A video-captioning service places its own proxy between its agent server and the Claude API. The proxy validates request bodies and refuses any field that isn't on its approved list. As soon as it goes live, every model call fails.

One cause to check in self-hosted Claude Managed Agents is `metadata.user_id`, a request-body field that holds the label `cma-server` or an identifier set with `inference.metadata.user_id`. The server sends it on calls to the Claude API, to Microsoft Foundry, and to model gateways that accept the same requests as the Claude API. On calls that carry the field, a proxy or gateway of your own must accept it. If it rejects the field, every model call fails.

The developer's fix is to add `metadata.user_id` to the proxy's approved fields. If the proxy later passes calls on to another provider, `metadata.user_id` can go with them.